**No ops engineer at the wedding planning startup**

Comparing 30 caterers takes a wedding planning app many model turns, and its founder wants one script to do the lookups instead. She has begun pricing servers to host those scripts, though nothing about her product calls for owning them.

She can skip the servers. Anthropic-managed programmatic tool calling, where Claude's code calls her tools from a code execution container, suits anyone on a supported platform and model who doesn't need their own execution environment. A tool definition enables it, with no infrastructure to run.

It requires the code execution tool at version `code_execution_20260120` or later. Her model, Claude Opus 5.5, is supported through the Messages API on the Claude API, Claude Platform on AWS, Claude Models on Google Cloud (Anthropic managed) and Microsoft Foundry (hosted on Anthropic). Claude Haiku 4.5 doesn't support the feature, and Managed Agents doesn't offer it.